Priya, a freelance designer, has a prototype site running on her own computer, and a client in another city wants to click through it this afternoon. She would also like a login in front of it so strangers cannot wander in.

The expose-localhost skill in the Ngrok Agent Skills plugin, listed in the Claude marketplace, is meant for this. It exposes a local service to the public internet using ngrok by starting a tunnel. The login is an option it offers: the skill can add OAuth, or a WAF (web application firewall), via ngrok's Traffic Policy. Her prototype is an HTTP service, which the skill handles. It also handles raw TCP, with SSH, RDP and databases named as examples, so the same skill would apply if she later needed to reach a database on that machine.